**Q: If the elements in a `/claim-chart` chart differ from my jurisdiction's pattern instruction, the local authority wins, yes?**

Yes. The notice that Anthropic's litigation-legal `/claim-chart` skill requires at the top of every output covers this point. It says the listed elements come from pattern jury instructions, the Restatement, or the claim language as parsed. It then says the controlling authority in the user's jurisdiction "may differ and always controls." The authorities it names are CACI, NYPJI, the circuit's pattern charge, the governing statute, and a Markman order (a court order construing patent claim terms).